A technical writer at an appliance maker has been handed an AWS login and asked to make the product manuals searchable by a support chatbot. She has never built such a collection in Amazon's console.

The README of the Claude Customer Support Agent, a quickstart in Anthropic's anthropics/claude-quickstarts repository, walks through creating a Bedrock knowledge base, which the app uses for context retrieval. In the AWS Console she selects Amazon Bedrock, clicks "Knowledge base" under "More", then "Create knowledge base". She names it and can leave "Create a new service role" as is. She chooses a source (Amazon S3 in the README's example, which needs a bucket created first) and a location. Then she selects an embedding model, Titan Text Embeddings 2 in the example, picks "Quick create a new vector store", and confirms. The knowledge base ID appears in the knowledge base overview.